Per-platform feature availability describes whether a Claude Platform feature can be used on Amazon Bedrock, Vertex AI or Microsoft Foundry. It is not static: what each cloud platform offers changes across releases. For that reason a cost profile of an application on one of these platforms treats every "is this feature available here" question as a lookup in current documentation. An assumed answer has no place in the profile.